**Is an old EFS bucket clean enough to reuse once its destination is gone?**

*Another team wants to set up customer-owned storage in the same S3 bucket. I figured the delete cleared it out.*

It didn't. On Claude Platform, deleting an Enterprise Frontier Safeguards (EFS, beta) storage destination removes nothing from the Amazon S3 bucket. Transcripts, Safety Cases, and your team's responses can still be sitting there, and anyone who has access to both the bucket and its key can read them.

Before anyone uses that bucket for customer-owned storage again, empty it. The bucket keeps versions, so clearing only the current files isn't enough: the earlier file versions have to go as well.